**Q: Getting HTTP 400 when updating a memory store on Bedrock. ID looks right. Why?**

Check whether the store is archived. The beta Update a Memory Store endpoint for Claude Managed Agents on Amazon Bedrock, `POST /anthropic/v1/memory_stores/{memory_store_id}`, rejects requests for an archived store with status 400.

As for the ID, the `memory_store_id` path parameter takes the identifier of the store you want to change, a string beginning with `memstore_`, for example `memstore_01Wf3kQ8tZxB2mVr7HcJ4aNd`. A correct ID doesn't help once the store has been archived, because the update of its name, description or metadata will still fail.